**Frontify plugin: tools for organizing content and metadata**

The Frontify plugin for Claude lets users sort files into folders or collections and apply metadata. Its listing in the Claude marketplace includes eight tools for organizing content and applying metadata:

```
frontify_create_folder
frontify_create_collection
frontify_add_collection_assets
frontify_create_project
frontify_add_asset_tags
frontify_add_asset_targets
frontify_add_custom_metadata
frontify_create_custom_metadata_property
```

The first four names refer to folders, collections and projects. The remaining four refer to tags, targets and custom metadata.